**My `ant` CLI admin session was going fine, and now the organization commands return 401. I exported the token to `ANTHROPIC_AUTH_TOKEN` earlier and haven't touched anything. What happened?**

The token has probably expired. It's short-lived, and nothing renews the copy held in that variable. Start by running the export again, which fetches a new token if the old one has expired:

```bash
export ANTHROPIC_AUTH_TOKEN=$(ant auth print-credentials \
  --profile admin --access-token)
```

Should the 401 responses continue, sign in again with the same `ant auth login` command you used originally, such as `ant auth login --profile admin --admin` or its `--scope "org:admin"` variant. Run the export once more after that.